**Spot the mistake: four OpenTelemetry slips with the Anthropic PHP SDK**

The Anthropic PHP SDK takes OpenTelemetry tracing options on the `Anthropic\Client` constructor and on individual calls. Each slip below puts an option in a place where it does not belong, followed by the correct form.

**Slip 1: handing the provider over directly.** A developer passes `$tracerProvider` as the value of `openTelemetry`. That named argument takes either an options array or `false`. A specific provider goes inside the array, keyed as `tracerProvider`:

```php
$client = new Client(openTelemetry: ['tracerProvider' => $tracerProvider]);
```

**Slip 2: `contentMode` at the top level.** Recording content in traces is controlled one level deeper, in a `traces` array:

```php
$client = new Client(
    openTelemetry: ['tracerProvider' => $tracerProvider, 'traces' => ['contentMode' => 'content']],
);
```

**Slip 3: removing the global provider to silence one client.** Spans can be turned off for a single client without touching any shared setup. Give that client `false`:

```php
$quietClient = new Client(openTelemetry: false);
```

**Slip 4: a conversation ID among the message parameters.** The ID that tags one call is a request option. It belongs in `requestOptions`, under `openTelemetry`, with the key `conversationId`:

```php
$message = $client->messages->create(
    maxTokens: 1024,
    messages: [['role' => 'user', 'content' => 'Hello, Claude']],
    model: 'claude-opus-5-6',
    requestOptions: ['openTelemetry' => ['conversationId' => 'conv_42']],
);
```

Notice that the name `openTelemetry` shows up in two positions. On the constructor it is a named argument that configures the client. On a call such as `messages->create` it is an array key within `requestOptions`, and it applies to that one call.